A solutions consultant is advising a bicycle brand that has a distinctive tone and its own return rules. The client asks which features would work on both sides of a support conversation, for staff and for customers alike, and whether the assistant could be made to sound like the brand.

Anthropic's case study on Amazon Q in Connect, the Claude-powered customer service assistant of Amazon Connect, lists three capabilities shared by agents and end-customers. Real-time response analysis automatically identifies customer intent, which is what the customer is trying to get done. Multi-turn disambiguation clarifies complex needs through dialogue, over several exchanges instead of one. Customizable prompt templates accommodate a business's unique voice, policies and workflows. That third capability is the one that speaks to the bicycle brand's tone and return rules.